Diego runs quality checks for a small game studio through a Claude Code plugin that has three strictness levels. A teammate typed a misspelled level into the config, and Diego wants the script to reject anything outside the three accepted words.

For a field with a fixed set of values, the parsing guide of the plugin-settings skill (plugin-dev toolkit, anthropics/claude-plugins-official) uses a bash `case` statement. The allowed values go in one branch; in the guide's example the field `mode` accepts `strict|standard|lenient`. A `*)` branch catches every other value, prints an error to stderr and runs `exit 1`. Here `FRONTMATTER` holds the YAML block taken from between the `---` lines of the `.claude/plugin-name.local.md` file.

```bash
MODE=$(echo "$FRONTMATTER" | grep '^mode:' | sed 's/mode: *//')

case "$MODE" in
  strict|standard|lenient)
    # Valid mode
    ;;
  *)
    echo "Invalid mode: $MODE (must be strict, standard, or lenient)" >&2
    exit 1
    ;;
esac
```